At a visual-effects studio, a tracker lists which Claude security sign-offs are live by replaying a stream of logged changes. One sign-off still shows as live, although it ran out on its own and no log entry said so.

These sign-offs are Security posture attestations: a person's recorded statement of how a Claude Enterprise organization stands on a control. The Compliance API Activity Feed records an activity, also called an event, when someone attests to a control, changes an attestation, or clears one. When an attestation ends automatically, the feed records it only sometimes, so a missing event does not prove that the attestation is still in effect.

The studio can keep reading the feed with `read:compliance_activities` or `read:org_audit`, and check its stored events against current results from the Security posture results endpoint.